When figures that Claude reports from QuickBooks seem off, the first step is to look at the same figures in QuickBooks itself. Data that is incorrect there as well is a matter for Intuit, which also takes questions about Intuit sign-in and QuickBooks subscriptions. Problems with a Claude account, a Claude plan, or plugin installation go to Claude support instead. This is how help is divided for the Intuit QuickBooks plugin in Claude.